`The model's tool call could not be parsed (retry also failed).` appears in Claude Code after a response says Claude is calling a tool but contains no tool call, and both retries fail the same way. Claude Code retries by asking Claude for the tool call, up to two times; before v2.1.307 it retried only once. The message ends the turn, and sending another message tries again.